**Where a garage's house rules land in the prompt**

A car repair shop's chat assistant runs on `claude-sonnet-5-6` with a system prompt of shop rules and a function for booking service bays. While tuning the wording, the developer wonders whether his rules come before or after the function details, and whether they survive at all.

They are kept. When a Claude API call includes the `tools` parameter, the API constructs a special system prompt from the tool definitions, the tool configuration and any user-specified system prompt. It is designed to instruct the model to use the tools and to supply the context they need. The parts appear in this order:

1. An intro: "In this environment you have access to a set of tools you can use to answer the user's question."
2. Formatting instructions
3. The tool definitions in JSON Schema
4. The user system prompt
5. The tool configuration

His shop rules therefore sit after the booking tool's definition.